**Checklist: what to collect from the Anthropic Go SDK before contacting Anthropic support**

Work through these items when a Claude API call made from Go fails and the cause is unclear.

1. **Confirm that the API answered.** The SDK returns `*anthropic.Error` when a response arrives with a non-success status code. A failed connection is a different type: `errors.As` finds a `*url.Error`, which might wrap a `*net.OpError`.
2. **Copy the request ID.** The SDK reads it from the response headers and exposes it as `RequestID`. This value helps Anthropic support with troubleshooting.
3. **Check existing logs.** If the program already logged `err.Error()`, that text holds the status code and any request ID for an error status.
4. **Note the status and error body.** The error carries `StatusCode`, the JSON of the error body (exposed much as on other response objects in the SDK), and the underlying `*http.Request` and `*http.Response`.
5. **Read the exchange itself.** `DumpRequest(true)` and `DumpResponse(true)` serialize the HTTP request and response; convert each result with `string(...)` to print it.

This function covers the list:

```go
func report(err error) {
	var apierr *anthropic.Error
	var urlerr *url.Error
	switch {
	case errors.As(err, &apierr):
		fmt.Println("status:", apierr.StatusCode)
		fmt.Println("request ID:", apierr.RequestID)
		fmt.Println(string(apierr.DumpRequest(true)))
		fmt.Println(string(apierr.DumpResponse(true)))
	case errors.As(err, &urlerr):
		fmt.Println("not an API error:", urlerr)
	default:
		fmt.Println("other failure:", err)
	}
}
```

Only the first branch has a status code, request ID and response to report, because those belong to `*anthropic.Error`.